**The opening of an initiation report, page by page**

The report template in the initiating-coverage skill, part of the equity-research plugin in Anthropic's anthropics/financial-services repository, assigns content to page ranges. A reader moving through a finished report meets the early material in this sequence.

**Page 1.** Figure numbering begins here, because figures are numbered in order of appearance. The first figure is typically the stock price chart or the revenue growth trajectory. As with every later figure, its caption belongs directly below the visual, and the source line that credits the data appears at the very bottom in smaller italic type.

**Page 2.** The table of contents lists eight main sections. With the page numbers printed in the template's sample, they are Executive Summary (1), Investment Thesis & Risks (3), Company Overview (6), Growth Outlook & Drivers (13), Financial Analysis & Performance (16), Industry Overview & Competitive Landscape (21), Valuation Analysis (27) and Appendices & Disclosures (31).

**Pages 3-5.** Investment Thesis & Risks occupies this range. The layout principle is to mix 2-3 charts into the text so that every page has words and graphics together. A page of text alone or of charts alone is ruled out.

**Pages 8-19.** The template's own heading for this range is "Company 101". It starts with a Company Description of one page. An overview of 3-4 paragraphs says in plain English what the company does, then how it makes money, who its customers are, where it has a geographic presence and what its scale or size metrics are. A business model diagram or visual on the same page shows how the company creates value.